# Questions about where things live when Claude Managed Agents uses your sandbox

These answers cover self-hosted sandboxes, a beta feature of Claude Managed Agents (beta header `managed-agents-2026-04-01`).

**If I host the sandbox, am I hosting Claude?**
No. Anthropic continues to run the agent and the model. What shifts to your infrastructure is tool execution, the files those tools touch, and their network egress. Hosting the entire Managed Agents service yourself is a different offering, named self-hosted Claude Managed Agents.

**Does tool output stay on my servers?**
It doesn't. Both the inputs and the outputs of tool calls travel to Managed Agents on Anthropic's side, because the model has to read a result before it can choose its next step.

**How does work reach my machine?**
Through a queue. An environment of type `self_hosted` holds one work item for each session created against it. A process you operate, the environment worker, claims an item, executes every tool call Claude asks for, and posts each result back.

**Who keeps the skills and memory stores?**
Anthropic stores both. After claiming a session, the worker downloads the agent's skills and that session's memory stores, so your sandbox has a copy for the session.

**Is zero data retention (ZDR) available?**
The feature is not eligible for ZDR. The one exception is self-hosted Managed Agents under Legacy ZDR. A session is a stateful resource, and its transcript remains until you delete it.

**Where should my Claude API key sit?**
On your own machine, where you use the `ant` CLI or an SDK to create sessions and read queue stats. Tool calls execute on the worker host and could read a key left there, so keep it off that host.